Fourteen microservices power a hotel-concierge product, and each needs keyless access to Claude. The platform team dreads configuring all fourteen by hand and asks how little manual setup it can get away with.

One federation rule made in the Claude Console is enough. With Workload Identity Federation (WIF), the team gives the `org:admin` scope to a single trusted workload, such as a GitHub Actions workflow in its infrastructure repository. That workload then manages federation issuers and every workspace-scoped federation rule through the Admin API.

The steps in the Console:

1. Open the Workload identity page at `platform.claude.com/keys/workload-identity`.
2. Select **Connect workload** and create one rule for the automation workload.
3. Under **Advanced rule options**, set the OAuth scope to `org:admin`.

The wizard then creates a service account with the Admin organization role, or asks for an existing admin service account. The rule should match one exact workload identity, not a broad pattern.